**Format, Valid Syntax and Task Following: matching each to a grader**

Format, Valid Syntax and Task Following are example criteria for evaluating a code generation prompt in Claude Academy's Claude with Amazon Bedrock course, and they split across two grader types. Format (only Python, JSON or regex, no explanation) and Valid Syntax work well with a code grader, which checks output programmatically. Task Following (directly addressing the user's task with accurate code) is better suited to a model grader, where another AI model assesses the output, because that type is flexible.